**A Zap (build-connector's exception mode)**

A Zap, in the build-connector skill of Anthropic's small-business plugin, is the exception to the default on-demand mode. It is a standing automation on Zapier's side that runs around the clock without Claude and keeps billing on its own. The skill builds one only when the owner needs something to happen while nobody is talking to Claude. Three requirements apply: the Zap is named explicitly in the consent step, it gets a name the owner can identify in the dashboard six months later ("Claude: ServiceTrade open work orders," not "Zap 47"), and it is turned on only after a test run passes.